**Can I script workspace setup for the Claude API instead of clicking through the Console?**

*We onboard a new team every few weeks and I'm tired of doing it by hand. Is there an API for this?*

Yes. Claude Platform workspaces, which separate projects, environments or teams within one organization, can be managed programmatically through the Admin API. It lets you create a workspace, list workspaces and archive one. For membership, you can add a member to a workspace, update that member's role and remove them. An onboarding script can therefore create the team's workspace and then add each person with a role.

Workspaces themselves and organization members are managed at the organization level, so these calls need Admin API credentials. A key scoped to a single workspace won't work.